A travel-itinerary company has a connector in Claude. People who add it without an existing account must leave, register on the company's site, and come back, and many never return. The developer wants registration to happen as part of adding the connector.

Sign in with Claude, in beta on Claude Platform, provides that path. When someone adds the connector from its listing or from a suggestion in a chat, Claude shows a dialog box offering **Continue with Claude**. The connector's authorization server, the component that handles its login, then signs the person in with Claude and creates their account. The person lands back in Claude with the connector already connected.

The developer builds that flow in the authorization server, then asks Anthropic to turn the dialog box on for the listing.